The Model Safety Bug Bounty Program from Anthropic is ongoing, and this determines when reports can be filed. Once a person has been accepted into the Program on HackerOne, they can submit jailbreak reports through it at any time. Acceptance comes first: joining is by application. The reports that the Program seeks describe universal biological jailbreaks, which are generalized techniques that get past Anthropic's Constitutional Classifiers across many prompts.